**How many different keys am I going to be juggling if we run Claude Managed Agents on our own servers?**

Three. Self-hosted Claude Managed Agents, where you host both the service and the sandboxes, keeps them separate:

| Credential | Holder | Authenticates |
| --- | --- | --- |
| Server API key | Your applications, the `ant` CLI, the admin CLI | Requests to your server |
| Inference credential | The server | Its model calls to your inference provider |
| Environment key | Workers that poll the server | One environment's work queue and sessions |

Workers are the programs that take work from the server and run the agent's shell and file tools in your sandboxes. The inference provider is whoever runs the model, which is the Claude API by default.